For a translation agency's terminology agent, a developer is adding a model dropdown. Only models that reason between glossary lookups should appear, and the app calls the Claude API through both the Messages API and Managed Agents.

That behavior is interleaved thinking, part of adaptive thinking. On the Claude API, both products offer it on the same models:

- Claude Opus 5.6, 5.5, 5, 4.8, 4.7 and 4.6
- Claude Sonnet 5.6, 5.5, 5 and 4.6
- Claude Haiku 5.5
- Claude Fable 5.2, 5.1 and 5
- Claude Mythos 5.2, 5.1, 5 and Claude Mythos Preview

Claude Opus 4.5 and Claude Haiku 4.5 need separate handling. They have interleaved thinking only in beta on the Messages API, with the deprecated extended thinking and the `interleaved-thinking-2025-05-14` header, so they don't belong in the Managed Agents list.